A platform engineer hosts his company's catalog of Claude plugins in a repository on Bitbucket Data Center, and a sister team keeps theirs behind a GitLab deploy token. Claude Desktop couldn't authenticate to either, so he mirrors both catalogs to another host with a nightly script.

The mirror can be retired on a third-party (3P) deployment running Claude Desktop v1.37937.0 or later. That release, dated 2026-08-25, added support for plugin marketplace credential helpers that return a username or `authtype=Bearer`. A credential helper supplies the credentials used to reach a marketplace. With those two kinds of response supported, marketplaces hosted on Bitbucket Data Center or behind GitLab deploy tokens can authenticate. He has the helper return a username or `authtype=Bearer`, whichever the host expects, and points the marketplace at the original repository.